Flashcard Drillmaster and Study Planner are two agents in the `law-student` plugin of Anthropic's Claude for Legal repository. Flashcard Drillmaster can either generate flashcards or drill them, and it sorts them into Leitner-style buckets. Study Planner builds a long-term study plan with scheduled sessions, and the plan adapts to session history. Their slash commands are:

```
/law-student:flashcards
/law-student:study-plan
```